While wiring up a generator for aquarium care encyclopedias, a developer sees a cut-off reply with two lists of content and isn't sure which one to send in the follow-up request.

The reply is a paused turn from Resumable Messages, the Claude API beta (`resumption-2026-10-08`) for continuing long responses. Its relevant fields look like this:

```json
{
  "content": [{ "type": "thinking", "thinking": "", "signature": "EqQBCgIYAhIM..." }],
  "incomplete_content": [{ "type": "incomplete_text", "text": "An ind", "citations": null }],
  "stop_reason": "max_tokens",
  "stop_details": {
    "type": "max_tokens",
    "resumption": { "type": "available", "token": "Er0BCkYIBxgC..." }
  }
}
```

Each field has its own job. `content` holds the blocks that are complete, and they go back in an `assistant` message at the end of `messages`. `stop_details.resumption` holds the token, which the next request sends as `resumption.token`. `incomplete_content` shows the unfinished output for information only, and its items never go into `messages`. The API replays incomplete blocks itself when the turn resumes.